Preparation for Anthropic's Claude Code, Level 2 workshop happens on the participant's laptop before joining. Claude Code must be installed and signed in with any paid Claude plan, and participants whose company has a plan should use that one. The laptop also needs git and Node. In addition, participants need a GitHub account that can add a GitHub Action to a repo. Anthropic asks them to run their first prompt before the session starts.